Project tags reach Compliance API clients through Get project details, while List projects doesn't return them. They come in a `tags` object that is never `null`. The object is `{}` in cases such as a deleted project or an organization that isn't eligible for tags. If the API can't read the project's tags, the request returns a 503 error. These endpoints are available only to Claude Enterprise organizations.